**Stopping Claude Code from compacting a conversation with a hook**

Blocking compaction from a hook became possible on April 13, 2026, with Claude Code 2.1.105. A hook script signaled the block either through its exit status, using code 2, or through its returned value, `{"decision":"block"}`. For example, a shell hook could end this way:

```bash
exit 2
```

The hook event for this purpose is PreCompact.